A credit officer types "What risks does this company face?" into an internal tool that Luis maintains. The question concerns a lengthy financial report, most of which, such as the Balance Sheet or Market Data sections, is not where the answer lives.

With Retrieval Augmented Generation (RAG), Luis's tool has already split the report into chunks, meaning smaller pieces of text such as Strategy Outlook, Balance Sheet, Auditor's Report and Risk Factors. When the question arrives, the tool searches through those chunks and locates the "Risk Factors" section. It then sends Claude a prompt through the Claude API containing the officer's question and just that one chunk. The rest of the report stays out of the prompt, letting Claude concentrate on the content that is relevant.